**I assume Fundraise Up for Organizations only reports donation totals. Can it do any real analysis?**

That assumption is too narrow, going by what Fundraise Up says on its Claude marketplace listing. The company states that Fundraise Up for Organizations lets users compare giving across periods, such as one stretch of time against another, and discover their top supporters. It also says users can track recurring giving and retention. On the question of where money comes from, the listing says the plugin shows which campaigns, countries and traffic sources drive donations. These are Fundraise Up's own descriptions of the plugin.